**Trusting a corporate proxy's root from sandboxed git on Windows**

A TLS-inspecting corporate proxy may depend on a root certificate that exists only in the Windows certificate store. Git running in the Windows (alpha) sandbox of Anthropic Sandbox Runtime (srt) will not see it there, since git on its OpenSSL backend takes trust from a PEM bundle and not from the store. If the host does not terminate TLS itself and the network path requires such a store-only root, the host has to supply it by placing it in a PEM bundle and setting `GIT_SSL_CAINFO` to that bundle.